**Q: When a Claude for Financial Advisors skill needs email, CRM and portfolio data all at once, what does the actual reading?**

That work goes to `source-extract`. It pulls one system's data for one household that has already been identified, and it returns that data as a filled field schema, meaning a defined set of fields with their values filled in. A skill that needs several systems read at once dispatches `source-extract` once per source. For email, CRM and portfolio data, that means a separate dispatch for each system, with each one responsible for a single system and the same household.